A supplier-sourcing agent for a coffee roaster makes many lookups, reasoning between each one. To free up room, the developer has old reasoning cleared from the conversation, and cache hits on the history then fall sharply.

On the Claude API, when a thinking block (a block holding Claude's reasoning) is dropped or cleared, cached messages miss from that block onward. The cached tools and system prompt are kept. The position of the removed block therefore matters: clearing one near the start of the conversation affects the messages from that early point on.

This agent uses interleaved thinking, which puts thinking blocks between tool calls, so a strip or a drop can invalidate more of the cache. The developer weighs the context window space gained from thinking block clearing against those message misses before clearing.